**Support ticket thread: moving an agent onto a self-hosted Claude Managed Agents server**

**Developer:** I adapted a cURL sample to save my agent on our own server. Before I debug anything else, is there something in the sample I should change?

**Operator:** Yes, the host. Swap `https://api.anthropic.com` for `$ANTHROPIC_BASE_URL` in every cURL sample. If you leave the original host in, your credential goes to Anthropic.

**Developer:** Done. Now the save returns `400`, and the message finishes with `web_search is turned off`.

**Operator:** That is our server's `web_tools` configuration disagreeing with your agent. Saving the agent, and starting sessions with it, will keep returning `400` until one of them changes. We have web tools off. I can enable them, or, if the agent doesn't need search, you can set this in its entry for that tool:

```json
"enabled": false
```

**Developer:** It does need search, so please enable them. After your change I still get `400`, but the message now names a domain.

**Operator:** The tail of the message always shows the cause, and this one is different. A named domain, or a maximum content size, means the agent goes beyond the limits we set on what agents can read. Update the agent so that it stays within them.

**Developer:** It saves now. I also created a scheduled deployment, the object that starts sessions on a schedule. It never fires, and its runs list no error.

**Operator:** Silence like that has two known causes. Servers that were busy or down produce late and skipped runs. The other applies to us: this server uses our own authorization service, and schedules don't run on such a server.